Before each board meeting, Mei, who directs a small nonprofit, spends hours pulling together public information about her field and matching it against what sits in her own email. The result she needs is one thorough written report rather than a list of scattered answers.

Claude's research feature is built for this. It creates in-depth reports by synthesizing information from multiple sources, and those sources span both the web and the user's integrations, meaning connected sources such as a calendar and email. Mei's public findings and her own material can therefore feed the same report.

She uses research and describes the report she wants. The feature is optimal for gathering that takes five or more tool calls over 1-3 minutes. A quick one-off fact would be better served by Claude's web search, which suits queries needing one or two tool calls.